A parent organization can have several organizations under it, and Access Transparency does not spread among them through a key. Access Transparency is the record of human access to covered content by Anthropic personnel. When one organization attaches a customer-managed encryption key (CMEK), the feature doesn't turn on for the others under the same parent. An organization whose key is already attached should not take the feature for granted either, since it might not be on. Its Anthropic account representative can check.